When reviews run is a per-repository setting in Code Review, the Team and Enterprise feature in which Claude reviews GitHub pull requests, and an Owner can change it once the feature is on. No matter which option the Owner picks, a person with write access to the repository can start a review by leaving this comment on the pull request:

```
@claude review
```